**How is the API key passed in a request to the Claude API's Add RBAC Group Member endpoint?**

Anthropic's example request sends the key as a bearer token, meaning the `Authorization` header contains the word `Bearer` followed by the key. In curl, with the key stored in the `ANTHROPIC_API_KEY` environment variable, the header is:

```bash
-H "Authorization: Bearer $ANTHROPIC_API_KEY"
```

Note the double quotes, which let the shell substitute the variable's value. That header goes on the request to `POST /v1/organizations/rbac_groups/{rbac_group_id}/members`, the endpoint that adds a User to an RBAC Group. The RBAC Groups API is open to Claude Enterprise organizations only.